**Making a restriction outlast the message that stated it**

You told Claude not to push, and later in the session the restriction seems to have vanished. One cause is context compaction dropping the message in which you said it. In Claude Code's auto mode, the classifier model that checks actions finds conversational boundaries by looking through the transcript each time, with no stored rule behind them. Once the message is gone, the boundary can go with it. To guard against that loss, express the restriction as a deny rule.